**Keeping Claude's answers from a VS Code conversation**

How you keep an answer in the Claude Code VS Code extension depends on what you need. To return to a response later, hover over it and choose **Bookmark response**; rereading this session's saved responses beside the conversation is then a matter of typing `/bookmarks` in the prompt box and picking one. For a copy of a single response, the hover action is **Copy response**, and the newest response has a shortcut in `/copy`. When you want the entire conversation, as copied plain text or as a file, type `/export`.